Sticking to a company's slide templates and picking a chart that suits the data are two parts of deck building in which Anthropic reported progress on December 16, 2026. The company described both as improvements, without giving measurements, in an announcement about its Microsoft 365 add-ins. The product it credited with getting better at them was Claude for PowerPoint.